A moving company's quote builder shows a spinner labelled "waiting for next step" and clears it only when a note arrives ahead of a tool call. On some quotes, no note comes before the distance lookup and the spinner never clears.

The notes are progress updates, requested on the Messages API with `thinking.display: "updates"` and the `thinking-display-updates-2026-08-18` beta. They are not guaranteed before every call. `claude-opus-5-5` can skip one, or it can write a short remark as a text block rather than a thinking block. The quote builder has to handle both: move on when a `tool_use` block arrives with no note, and display `text` blocks too.

A system prompt can ask for a note before each call. In Python, it is an argument to `client.beta.messages.create`:

```python
system="Before each tool call, say what you found and what comes next.",
```

This is a request to Claude, so the handling for both cases stays.